A `compaction` entry shows up in `usage.iterations` only when the Claude Messages API triggers a new summary during that request. Passing back a `compaction` block from an earlier response creates no such entry, adds no compaction cost, and leaves top-level `input_tokens` and `output_tokens` accurate. The array itself is always returned while the `compact-2026-01-12` beta for threshold compaction is enabled, even when nothing was compacted.